**Understanding meaning without waiting on a review queue**

Bag-of-words models and simple pattern matching often struggle to capture the tone, intent and context of a post. People are excellent at grasping meaning, although human moderation is more expensive than traditional machine learning, takes review time and means hiring staff fluent in every language the platform supports. A platform that wants semantic understanding along with fast moderation decisions can get that combination from Claude.